Grace works at a firm that resells Zoom, and she is connecting its onboarding tool to Zoom Commerce. For each new client the tool should check existing accounts, open a new one, and attach the client's contact people. She needs to know whether one permission handles all of it.

It takes three, according to the granular scopes reference in the Zoom plugin of Anthropic's knowledge-work-plugins repository. The OAuth scope `zoom_commerce:read:account:admin` covers both lookups: listing accounts associated with a Zoom Partner/Sub-Reseller by account type, and getting account details for a partner, subreseller or end customer. Creating an end customer account uses `zoom_commerce:write:sub_account:admin`, whose resource name is `sub_account` rather than `account`. Adding contacts to an existing end customer, or to one's own account, uses `zoom_commerce:update:account:admin`. Grace's workflow touches all three steps, so she requests all three scopes.